**Can SDK middleware log every model call my Managed Agents agent makes?**

*I added a logging middleware to my Anthropic SDK client, hoping to trace each step the agent takes with the model. Will those calls appear?*

They won't. SDK middleware is code that runs around the HTTP requests your own SDK client sends. With Managed Agents, that means it runs on the calls your client makes to the Managed Agents API, and your logger records those.

The model calls that the agent makes within its loop are outside the middleware's view, so it can't log, time or modify them. Middleware support for Managed Agents is in beta, for all models, on the Claude API, Claude Platform on AWS, and Claude Models on Google Cloud (Anthropic managed).